**Q: I'm a second-year grad student in materials engineering. Claude's Scientific Problem Selection skill installs from a "life-sciences" marketplace, so I assume it's meant for biology lab heads and not me?**

That assumption is mistaken on both counts. The Scientific Problem Selection skill is designed for scientists and engineers at any career stage and in any domain of research, so a graduate student in materials engineering is within its intended audience. The marketplace name, `anthropics/life-sciences`, is where Claude Code installs the skill from. What matters for fit is your goal: the skill is for people who want to deliberate carefully on selecting a scientific problem and refining it.